**Q: I've been reading through Anthropic's legal plugin, and I keep mixing up business days and calendar days. What timelines does its compliance-check skill give for CCPA/CPRA requests?**

A: The compliance-check skill in Anthropic's Legal Productivity Plugin uses both kinds of day for CCPA/CPRA data subject requests. The initial acknowledgment is due within 10 business days. The substantive response is due within 45 calendar days, and that period can be extended by 45 days with notice. Of the four regulations in the skill's timeline table, CCPA/CPRA is the only one with a stated acknowledgment deadline. The skill does not provide legal advice and says to verify current requirements with authoritative sources.